Hannah's MCP (Model Context Protocol) server sends the client's model ten tools but wants only two usable on certain turns. Her workaround deletes the other eight from the request each time, and she asked how the protocol might someday handle this more cleanly.

SEP-1577, Sampling With Tools, created 2025-09-30, sketched putting an `allowed_tools` list inside the tool choice field of a sampling request, similar to what OpenAI did:

```typescript
interface ToolChoice {
  mode?: "auto" | "required";
  allowed_tools?: string[]
}
```

The aim was to enable or disable tools without breaking context caching. This shape was a possible follow-up, not part of the SEP. The `ToolChoice` that SEP-1577 defined for `sampling/createMessage` has only `mode`, with values `"auto"`, `"required"` and `"none"`, so Hannah should not send `allowed_tools` on the strength of this SEP.